**How to run the validation gate in the tres-rollup-rules skill**

Step 2.5 of `tres-rollup-rules`, a skill in the TRES Finance plugin for Claude Code, is a mandatory quality gate. It tests candidate rollup rules, which consolidate repetitive sub-transactions into one entry per interval, before the user sees them. The skill directs Claude through these steps.

1. Invoke the `tres-rollup-review` skill once through the Skill tool. The call loads the review checks into Claude's own context. It does not start a separate agent and takes no arguments, since the candidates are already in context and nothing needs to be passed.
2. Take the candidates one at a time. For each, run the review's Check 1, which is a single `subTransactionRollupRulePreview` call, then Check 2 and Check 3.
3. Record a verdict of PASS, DROP or FIX for each candidate, with its exact sub-transaction and parent-transaction counts. Ten candidates produce ten preview calls and ten verdicts.
4. Drop any candidate that matches 0 sub-transactions, because that rule would do nothing.
5. Fix configuration problems: inverted dates, a min greater than the max, an identifier on the wrong direction, mutually exclusive prefixes, or a bad cutoffTime.
6. Hold back every dropped candidate, and every candidate with an unresolved fix, from Step 3, where results are presented.

Dropped candidates still appear in the skipped table of the HTML proposal report, with a reason such as "0 matching sub-txs". In that report, red marks only actual problems in the validation status. Impact badges are green for HIGH, indigo for MEDIUM and grey for LOW, because high volume counts as a good result.